The HIPAA settings example README, `examples/settings/README-hipaa.md` in the anthropics/claude-code GitHub repository, describes how Claude Code sessions begin for an organization that has the HIPAA configuration applied. Sessions start in Manual mode. Auto mode, in which a classifier reviews each action in place of a person, is not removed by the HIPAA configuration and stays available to developers.